Priya runs a legal-research tool that hands long document reviews to a subagent, a helper agent that Claude launches for part of the work. Her users stare at a spinner for minutes and ask whether anything is happening.

The TypeScript Agent SDK sends a message for this case. `SDKTaskProgressMessage`, with `type: "system"` and `subtype: "task_progress"`, arrives periodically while a subagent or background task runs. It always carries `task_id`, `description` and a `usage` object holding `total_tokens`, `tool_uses` and `duration_ms`. The fields `run_id`, `tool_use_id`, `subagent_type`, `last_tool_name` and `summary` are optional, so Priya's code must cope with their absence. `run_id` requires Agent SDK v0.3.292 or later.

```typescript
import { query } from "@anthropic-ai/claude-agent-sdk";

for await (const message of query({ prompt: "Review these contracts" })) {
  if (message.type === "system" && message.subtype === "task_progress") {
    const { total_tokens, tool_uses, duration_ms } = message.usage;
    console.log(message.description, total_tokens, tool_uses, duration_ms);
  }
}
```